**Seeing each Claude cost lever's effect in a notebook**

A developer who wants to watch cost-saving techniques act on a real agent, instead of only reading about them, can run an example in which a single lever is added at each step. Cost per task is reported after every change, so the effect of each step on the working agent is visible. Anthropic publishes this runnable notebook as its cookbook titled "cost optimization on the Claude API," part of the Claude Platform cookbook.